The same greeting-card verse generator runs in two AWS accounts. In one, Claude Opus 5.6 on Amazon Bedrock answers normally. In the other, every request to that model is rejected, though the code is identical.

The data retention setting can explain the split. When neither Anthropic nor AWS has confirmed an account for zero data retention, Claude Opus 5.6 runs only in a mode that stores prompts and responses, such as `aws_review`.

An account that already has retention on, perhaps enabled earlier for Claude Fable, can call the model, and its Claude Opus 5.6 prompts and responses are retained as well. An unconfirmed account with retention off gets rejections from Bedrock. To fix the second account, the developer opens the Claude Opus 5.6 card in AWS's Anthropic model cards and follows its instructions for turning on 30-day retention.